Planning lessons, creating activities and developing interventions for individual students are the tasks for which ClassDojo gives every teacher a Claude-powered AI teaching assistant. Anthropic's case study lists it first among the key products in which ClassDojo uses Claude to simplify teachers' lives. The name of this teaching assistant is Sidekick.